An auction house's Python agent traces the ownership history of paintings through archive lookups. The developer gave Claude a place for notes in the opening request only, and asked for stale lookups to be removed only in later ones. Notes and cleanup never operate together.

The memory tool, which lets Claude keep memory files, and tool result clearing, a context editing strategy in beta, are combined by enabling both in the same request under the `context-management-2025-06-27` beta:

```python
response = client.beta.messages.create(
    model="claude-opus-5-6",
    max_tokens=4096,
    messages=[{"role": "user", "content": "Trace lot 14."}],
    tools=[{"type": "memory_20250818", "name": "memory"}],
    betas=["context-management-2025-06-27"],
    context_management={"edits": [{"type": "clear_tool_uses_20250919"}]},
)
```

The edit needs nothing beyond its type. Defaults then apply: clearing starts past 100,000 input tokens and keeps the 3 most recent tool uses. Claude Opus 5.6 and Claude Sonnet 5.6 get no API warning before clearing, so check that findings are saved early enough.